An IT generalist at an online language school has saved a Stripe key in Claude Tag so that Claude can help staff with subscription questions. Before announcing it, she wonders whether the key is the whole job, or whether Claude also needs some guidance on talking to Stripe.

There is a second piece. The Stripe connector in Claude Tag holds the credential, and it should be paired with the Stripe plugin from Anthropic's plugin marketplace so that Claude knows how to call the Stripe API.

The two pieces live on different tabs. The connector is on the **Claude's connectors** tab under **Organization settings > Claude Tag**. The plugin is added on the **Skills and plugins** tab of the Claude Tag admin settings, at `https://claude.ai/admin-settings/claude-tag?access=plugins`. She opens that tab and adds the Stripe plugin, and the pairing is complete.